# One credential per client in the Claude API SDKs

Moving to Claude API version `2026-10-21` changes how Anthropic's SDKs authenticate. An API key used to travel in `X-Api-Key`, while an authentication token traveled in `Authorization`. Both now use `Authorization`, and because they share that header, a client holds exactly one credential. Python SDK v1, TypeScript SDK v0 and C# SDK v12 sent both, each in its own header, when a client had a key and a token.

Each language has its own set of credential options:

| SDK | The credential is one of |
|---|---|
| Python v2 | `api_key`, `auth_token`, `credentials`, `config`, `profile` |
| TypeScript v1 | `apiKey`, `authToken`, `credentials`, `config`, `profile` |
| C# v13 | `ApiKey`, `AuthToken`, `ClientOptions.Credentials` |

Python v2 raises `ValueError` when two or more are given to the constructor or to a single `copy()` or `with_options()` call, and `None` is not counted. Version 1 raised `TypeError`, and only when the conflict was among `credentials`, `config` and `profile`. TypeScript v1 throws a `TypeError` for two or more in `new Anthropic()` or in one `withOptions()` call, ignoring `null` and `undefined`.

In Python v2 and TypeScript v1, a credential supplied in code ends the search: the client doesn't look for another in the environment or on disk. When code supplies none, the client takes the first of these that is set:

1. `ANTHROPIC_API_KEY`
2. `ANTHROPIC_AUTH_TOKEN`
3. The profile named by `ANTHROPIC_PROFILE`
4. The workload identity federation variables
5. The active profile on disk, which is the one the `active_config` file names, or `default` otherwise

If the first two variables are both set, the key is used and a warning is logged once.